**We handle data subject requests and the occasional subpoena. How does `/legal-response` deal with deadlines?**

The `/legal-response` skill in Anthropic's Legal Productivity Plugin gives Claude two instructions here. The general one is to track response deadlines and offer to set calendar reminders. A stricter one covers regulated responses, and the skill names two: subpoenas and data subject requests (DSRs), which are requests for access to, deletion of or correction of data. For these, Claude is told to "always note the applicable deadline and regulatory requirements". The skill does not provide legal advice, and it says that qualified legal professionals should review generated responses before sending, especially regulated communications. It adds that subpoena responses almost always require individualized counsel review.